Proactive morning briefings with fresh insights, in place of investigating problems after they appear, are what brands get by scheduling Triple Whale's agents for regular analysis. Brands choose among ready-made agents covering acquisition, retention, website conversion and business operations, customize them, and set how often each one runs. This collection, part of Triple Whale's system built around Claude, is called the Agent Library.